**Partial save on a workspace request: is retrying safe?**

*My Claude Admin API workspace request for Enterprise Frontier Safeguards customer-owned storage says some changes might have been saved and others not. Won't a retry apply things twice?*

It won't. Changes that were already saved aren't repeated, so you can resend the same request. Read the response's message first, though. If it tells you to set `safeguards_storage` to `none` first, do that before resending. The field's spelling depends on the SDK language:

| Language | Name |
| --- | --- |
| Java, PHP | `safeguardsStorage` |
| C#, Go | `SafeguardsStorage` |

One exception matters in Enterprise Frontier Safeguards (beta): a create request that returns `workspace_created_incomplete` must not be sent again.